Mapping every line of a per-key Claude usage report to a known API key can fail for one group of results, and that does not signal an error. Some usage never involved a key: it came from playground in the Claude Console or, earlier, from the legacy Anthropic Workbench. For Claude Console organizations, the legacy Usage and Cost API represents such usage as `api_key_id: null`, including in reports from `/v1/organizations/usage_report/messages` that group by API key.